Hannah handles onboarding at a school district office that has a Claude Enterprise plan, and she holds the Admin role. This week she needs to add three staff members, drop one who resigned, withdraw an invitation sent to a wrong address, and bring in a new technology director as an Owner.

Membership permissions on Claude Team and Enterprise plans cover most of her list. Admins, Owners and the Primary Owner can invite new members, remove members and cancel invitations, so the first three jobs are hers.

The director is a different matter. Only Owners and the Primary Owner can invite or remove Admins and Owners, and only they can modify roles. Hannah cannot invite him as an Owner or promote him afterwards, so she has to ask an Owner or the Primary Owner. Users have no membership permissions.